**A number on a sticky note**

Wen, the treasurer of a community theater, finds a sticky note from a colleague with nothing on it but a transaction number and the words "did this change?" The theater keeps its books in DualEntry, and Wen wants to find the entry and see what has happened to it.

With the DualEntry plugin for Claude, he can ask in a conversation. Its Claude marketplace listing says the plugin can look up any transaction by number and trace audit trails. Its record tools are `get_record_by_number`, `get_record_detail`, `get_record_history`, `get_related_records`, `search_records` and `save_record`.

Judging by the names, `get_record_by_number` fits the number on Wen's note and `get_record_history` fits his colleague's question about changes. His existing DualEntry role and permissions govern what he can access.